Working from a coworking space for the day, Ivan, a site reliability engineer, asked Claude Code to read console logs from a staging page. Claude answered with "No browsers are connected".

In Claude Code's Chrome integration, this error has two explanations. Either Chrome isn't open with the Claude in Chrome extension signed in to the same claude.ai account and organization as Claude Code, or Claude Code can't reach `bridge.claudeusercontent.com`.

Ivan checks them in order. First he confirms that Chrome is open and that the extension's account and organization match Claude Code's; `/status` shows Claude Code's organization in its `Organization` row. If those all line up, he checks whether the network lets Claude Code reach `bridge.claudeusercontent.com`, which is worth testing on an unfamiliar network like the coworking space's.